# Troubleshooting: errors from List Project Tag Keys

This entry covers failed calls to `GET /v1/organizations/apps/project_tag_keys`, the Claude Admin API endpoint that lists an organization's project tag keys.

## The request returns `404`

Two causes lead to this status. Check the headers first: each request has to carry `anthropic-beta: ce-project-tags-2026-10-09`, and one that lacks it gets `404`. The SDKs and the `ant` CLI send the header on your behalf, so it is hand-written HTTP calls, such as curl commands, that need it added.

If the header is present, look at the organization. Project tags in the Admin API are a beta feature for eligible Claude Enterprise organizations, and an organization that doesn't have access to project tags also receives `404`.

## The second page returns `400`

The `page` query parameter takes the cursor found in the previous response's `next_page` field, and it has a maximum length of 1024. The cursor must travel with the same `include_archived` value (the flag for listing archived keys) as the request that produced it. If page one was fetched with `include_archived=true` and page two drops the parameter, the value falls back to its default of `false`, the two no longer match, and the result is `400`. Repeat the original value on every page.

## The body contains an error code

Read `error.details.error_code` in the response body. The endpoint has two specific codes:

| Code | HTTP status |
|---|---|
| `cmek_key_disabled` | 400 |
| `sandbox_egress_restricted` | 403 |

Because a mismatched cursor and `cmek_key_disabled` both arrive as `400`, the status alone does not separate them; check whether `error.details.error_code` is `cmek_key_disabled`. Any of the general HTTP errors can be returned as well.